To show where an extracted value sits in a clinical note, an entry quotes the note word for word, usually the surrounding phrase or sentence so the meaning is unambiguous, and points to a section header and/or approximate line. For a number, it also copies the unit exactly as written, or leaves it null if no unit appears. Those three pieces are the `span`, `location` and `unit` fields of the clinical-note-extract skill in the anthropics/healthcare repository from Anthropic.